Three prices and two conditions define one batch of results in Anthropic's Claude Platform cost guide. The prices, applied to every run's recorded token counts, were $0.10 USD per million cache-read tokens (the model's current rate), $2 USD per million input tokens and $10 USD per million output tokens. As for conditions, the build tested was pre-release, and a fallback model never supplied an answer. The batch is the set of Claude Sonnet 5.5 runs from September 24, 2026.